A pottery-supply shop's glaze-advice bot lives in Azure Container Apps, and its developer must tell Anthropic exactly which service is allowed in. He needs to know what to switch on and which number to copy.

Workload Identity Federation with Microsoft Entra ID uses a managed identity here. In the Azure portal he opens the resource, goes to **Identity**, and either turns on **System assigned** or attaches a user-assigned identity. The value to record is the **Object (principal) ID**. This GUID becomes both the `sub` and `oid` claims in the Entra token, and the Anthropic federation rule, which decides what tokens can be exchanged for Claude API access, matches on it.

The resource's **Identity** page shows the ID. For a user-assigned identity, he reads it from the **Overview** page of the managed identity resource. A managed identity has only a service principal in Entra, with no app registration.